**Client-side fallback middleware: beta Messages methods only**

The client-side fallback middleware for Claude API refusals has a narrow reach: it handles calls to the beta Messages methods and nothing else. Its purpose is to get a refused request retried on another model. A call made through any other method receives no fallback from the middleware, so a refusal on that call is returned as is, with `stop_reason` set to `refusal`.